Historical usage and cost data for an organization is available through code with the Usage and Cost Analytics API, in beta on Claude Platform. It breaks token usage and cost down by chosen dimensions: workspace, API key, model, service tier, or the identity behind each request, meaning a user or a service account. For Claude Console organizations, the figures are similar to what the Console shows on its Usage page and its Cost page.